Fifteen tools make up the full tool list of one Claude marketplace plugin for search advertising on Google Ads and Microsoft Advertising (Bing Ads). Setup and status account for a third of that number, through `activate_ad_accounts`, `get_connections_status`, `get_tool_schema`, `get_usage_status` and `start_here`. The plugin with this set of 15 is Adspirer Search Ads.